Suppose a Max or Ultra subscriber reaches a plan limit in Claude, Claude Code, or Claude Cowork and expects the plan's monthly API credits to pay for continuing. They won't, because those included API credits do not apply there. Working beyond the plan's included limits on pay-as-you-go pricing draws on a different kind of credit, called usage credits.